**Writing a CLAUDE.md file for one package or module**

A single package inside a monorepo, or a distinct module, can have its own CLAUDE.md file that states the package's name and purpose and shows an import or usage example under Usage. It then names what the package exports and explains why each dependency is there, ending with a Notes list:

```markdown
## Key Exports

- `<export>` - <purpose>

## Dependencies

- `<dependency>` - <why needed>

## Notes

- <important note>
```

This layout is the Package/Module template in the `templates.md` reference of the claude-md-improver skill, part of Anthropic's claude-md-management plugin.